**Q: I'm writing our team's cheat sheet for Claude API tools, and web fetch has more versions than web search. Can you lay out what each one brought?**

Web fetch, a server tool that runs on Anthropic's infrastructure, has four versions:

| `type` | What it adds |
| --- | --- |
| `web_fetch_20250910` | The earliest listed version |
| `web_fetch_20260209` | Dynamic content filtering |
| `web_fetch_20260309` | A cache-bypass option |
| `web_fetch_20260318` | Response-inclusion control |

The extra one compared with web search is `web_fetch_20260309`. Note on the sheet that these versions are capability-keyed: new and old are both current, so a developer chooses by the capability needed. No beta header applies to any of the four, and supported models vary by version.